Fever Event Discovery, a Claude marketplace plugin for discovering live entertainment events worldwide through Fever, provides two tools. Their names are `search_cities` and `search_events`. No other tools appear in the plugin's marketplace listing, which describes searching events by city, date, location, or keyword across concerts, shows, festivals, immersive experiences, and more.